**Q: How many indexes can I hand to the course's Retriever when I create it? What if I pass none?**

You can pass any number, as long as it's at least one. The Python `Retriever` class in Claude Academy's Building with the Claude API course, which wraps search indexes and merges their results, has this constructor:

```python
class Retriever:
    def __init__(self, *indexes: SearchIndex):
        if len(indexes) == 0:
            raise ValueError("At least one index must be provided")
        self._indexes = list(indexes)
```

The `*indexes` parameter accepts each index as its own argument, and the constructor stores them in the list `self._indexes`. `SearchIndex` is the protocol that indexes such as `VectorIndex` and `BM25Index` implement, with `add_document()` and `search()` methods. Creating a `Retriever` with no indexes raises a `ValueError`.